**Q: When I write issue descriptions or comments through Linear's API, what format should the text be in? I spotted a `descriptionState` field and wondered whether I have to build that myself.**

Write Markdown. In the Linear GraphQL API, `Issue.description`, `Comment.body`, `Document.content` and `ProjectUpdate.body` are all Markdown, so the same format covers issue descriptions, comments, documents and project status updates.

Linear also stores `descriptionState`, which is in ProseMirror format. You don't need to construct it yourself: the reference in the `linear-api` skill of Anthropic's claude-tag-plugins repository advises you to "write Markdown and let Linear convert." In practice, you put Markdown text in `description`, `body` or `content` and leave the conversion to Linear.